Whether the best traders are long or short Bitcoin is one thing a user might ask Claude about Hyperliquid markets. Others are where ETH's big liquidation clusters sit, how top traders and whales are acting on the S&P 500, whether gold is crowded with open interest building into a move, and which traders have been most profitable this month. Each of these is a suggested question for Coinversa Pulse, taken from that plugin's Claude marketplace listing.